`line_item_cardinality` identifies split transactions in Xero, according to the gotchas reference of the month-end-prep skill in Anthropic's small-business plugin. A split, meaning one purchase divided across several ledger categories, is a single Xero document whose `line_item_cardinality` is above 1. Because the split lives inside one document, the reference says that duplicate checks in Xero should "compare documents, never lines."